**Running the tool that Claude chose**

After Claude decides to use a tool hosted on a Model Context Protocol (MCP) server, the application has to send the tool's name and Claude's input parameters to that server and collect the result. In Python, a custom client class forwards both values to the client session, the server connection supplied by the MCP Python SDK:

```python
async def call_tool(
    self, tool_name: str, tool_input: dict
) -> types.CallToolResult | None:
    return await self.session().call_tool(tool_name, tool_input)
```

Whatever the session returns goes straight back to the caller. The async method that does this forwarding is `call_tool`.